Deciding which workflow to move past chat first is the purpose of a copy-paste prompt that Anthropic hands to nonprofit webinar attendees. Pasted into a person's own Claude, the prompt examines how that person has been using Claude and points to the workflow to move first. Attendees try it as the finishing exercise of "Claude for Nonprofits: Moving Your Workflow Beyond Chat", after the grant writing and donor data analysis demonstrations.